**My spreadsheet has one row for caching the FAQ text pasted into our Claude prompt and another for removing that FAQ. The total looks great. Any catch?**

The total counts the same spend twice. Both rows claim the input tokens of that one inlined FAQ. Prompt caching saves money by rebilling those tokens at the model's cache-read rate, while deletion saves money by not sending them at all. Once the text is gone, nothing is left to cache, so the two savings ceilings (the most each change could save) are mutually exclusive on the Claude API. Keep both rows for ranking, each computed on its own, and then reduce the lower-ranked one by the tokens it shares with the higher-ranked one before you total the column.